**From a sketch to finished assets**

A handwritten sketch is enough of a starting point for custom brand assets, and so is a plain idea or an existing brand document. The tool that makes this conversion is Claude, which can also produce QR codes as part of the work. When several formats are needed, the preferred style is carried across all of them.